**Q: The workflow I want to turn into a Claude skill is long and has a lot of moving parts. Any advice on writing it up? I assume I should only describe what the skill does and skip what it can't do.**

Include what it can't do. Anthropic's guide to creating Skills advises specifying what a skill cannot do in order to prevent misuse and manage expectations.

For a long process, the guide says to break complex workflows into discrete phases with clear inputs and outputs, and to include concrete examples showing correct usage. Your SKILL.md file, which holds the skill's name, description and instructions, can also include additional reference files and assets. These give further clarity and guidance about what you are asking the agent to do when the skill is triggered.